**Briefing: the Val Town plugin in the Claude marketplace**

Val Town is one of the plugins listed in the Claude marketplace, at claude.com/marketplace/plugins/valtown. Its listing states the purpose in one sentence: "Build and deploy on Val Town." The plugin shares its name with the platform it targets, so "Val Town" can mean either the marketplace entry or the place where the work is built and deployed.

Two kinds of component come in the package. The first is the Val Town MCP (Model Context Protocol) server. The second is a set of platform skills, meaning skills that deal with working on Val Town itself. Because the plugin bundles both, the server and the skills arrive together under a single marketplace entry.

The listing names eight subjects for the platform skills, in this order:

1. HTTP vals
2. cron/intervals
3. SQLite
4. email
5. OAuth
6. React UI
7. third-party integrations
8. templates

Besides this description, the plugin's marketplace page carries an install option, a link for viewing the plugin's code, and an install count.